**Q: So we've got a pile of files sitting in S3 and several internal systems behind credentials. If I build an agent on Claude Managed Agents for Amazon Bedrock, how does it get at any of that?**

A: Files and systems take different paths. For files, agents built on Claude Managed Agents for Amazon Bedrock can use files mounted from your Amazon S3 bucket. For MCP tools and internal systems, agents go through AgentCore Gateway, which holds the credentials and applies the IAM roles you define. Both are among the AWS primitives that the service inherits, so teams can add agents to existing workflows. Anthropic announced the service in public preview.